**Using the tool runner together with refusal retries**

The Claude SDK tool runner works on a message thread unless you turn that off, and a thread stays with a single model. A refusal retry goes to a different model: the client-side refusal fallback middleware (beta) swaps `model` and leaves `thread` in place. Combine the two by disabling the runner's thread, and omit `thread` from requests that you build yourself. Otherwise the retry of a continue request fails with `thread_fingerprint_mismatch`.